Questions about which assets are nearby, how long travel takes, or where shipments stand belong to the daily work of running a fleet, along with detention, dwell, routes and dispatch. A user can follow all of these through Claude when it is linked to the fleet's Samsara account. The link is provided by a Claude marketplace plugin named Samsara MCP.